Four data sources are named outright, Shopify, Meta, Google and Klaviyo, and 45+ others are counted alongside them in the Claude marketplace listing of one commerce plugin. All of them are combined into what the listing calls a "unified semantic layer," a common layer of data definitions that offers validated metrics, custom business rules and cross-platform attribution. The plugin that makes these connections is Polar Analytics.